**Cheat sheet: switching options off in each SDK language**

Several options of the self-hosted worker helpers in Claude Managed Agents (beta, header `managed-agents-2026-04-01`) have a special value that disables a behavior, and the value is written differently in Python, TypeScript and Go.

| Goal | Python | TypeScript | Go |
| --- | --- | --- | --- |
| Poll without blocking | `block_ms`: `None` | `blockMs`: `null` | `BlockMs`: `param.Null[int64]()` |
| No automatic stop signal | `auto_stop`: `False` | `autoStop`: `false` | `AutoStop`: `param.NewOpt(false)` |
| No cap on concurrent tool calls | `max_concurrent_calls`: `None` | `maxConcurrentCalls`: `null` | `MaxConcurrentCalls`: `-1` |

**Row 1** belongs to the work poller, the helper that claims work items from the environment's queue. The option sets how many milliseconds one poll waits for work before it returns. Numbers from 1 to 999 are allowed, the default is a 999ms long-poll, and the helper polls again by itself. Zero is outside the range, so only the null value gives a non-blocking check.

**Row 2** is also a poller option, on by default, that posts a stop for each work item after your loop body finishes with it. Switch it off when the loop calls `handle_item()` (TypeScript: `handleItem()`; Go: `HandleItem()`), because that method already posts the stop. Switch it off as well when the loop launches a sandbox and moves on, leaving the stop to the worker inside.

**Row 3** is accepted in two places: by `EnvironmentWorker`, the end-to-end helper, and by the session tool runner, `client.beta.sessions.events.tool_runner()` (TypeScript: `client.beta.sessions.events.toolRunner()`; Go: `client.Beta.Sessions.Events.NewToolRunner()`). The default of 1 runs calls one at a time. Raising it lets calls from different session threads overlap, so your tools must be safe to call concurrently.